Step 4 of the retrieval-augmented generation (RAG) implementation in the Claude Academy course "Building with the Claude API" processes the user's query. It converts the question into an embedding, a numerical representation of the text, by calling `generate_embedding`, the same course helper that embedded the document's chunks. In Python, with the course's example question, the step is one line:

```python
user_embedding = generate_embedding("What did the software engineering dept do last year?")
```